**How a developer machine finds a Claude apps gateway**

A Claude apps gateway is a service that an organization runs with `claude gateway --config /path/to/gateway.yaml`. It signs developers in through the organization's identity provider, sends inference to a configured upstream, and delivers managed policies by group. One part of the setup cannot come from the gateway: the keys that give its location. A client has to know where the gateway is before it can receive anything from it, so the gateway can't push the login keys itself. They are set on the client side, through Claude Code's managed settings.

For the Claude Code CLI, an administrator places a `managed-settings.json` file on each device, typically with an MDM (mobile device management) platform. Two login keys in that file send each developer's `/login` to the gateway. `forceLoginMethod` takes the value `"gateway"`, and `forceLoginGatewayUrl` holds the gateway's address:

```json
{
  "forceLoginMethod": "gateway",
  "forceLoginGatewayUrl": "https://claude-gateway.internal.example.com",
  "parentSettingsBehavior": "merge"
}
```

The JSON file is one of several managed sources that can carry these keys. Claude Code honors `forceLoginGatewayUrl`, `gatewayInternalNetworks`, and the `"gateway"` value of `forceLoginMethod` from any of these managed sources on the machine:

- `managed-settings.json`
- the macOS plist
- the Windows HKLM registry
- a policy helper

All four sit on the developer's machine, which is what allows the client to learn the gateway's address before it has signed in.